The author of a birdwatching-journal app on Claude Haiku 5.5 is writing a Python lookup table for dropped-reasoning reports and wonders what to do when a key is missing.

The reports are `input_transformations` entries, returned by the Claude API under the `thinking-binding-controls-2026-08-01` beta header when preserved thinking drops or flags a replayed `thinking` block. The set of values is open: later checks add new `type` and `reason` values, so code should skip what it doesn't recognize. Over the parsed JSON body:

```python
TYPES = {"thinking_dropped", "thinking_mismatch_allowed"}
REASONS = {"prefix_binding_mismatch", "model_binding_mismatch",
           "organization_binding_mismatch"}

for entry in body.get("input_transformations", []):
    if entry.get("type") not in TYPES or entry.get("reason") not in REASONS:
        continue
    print(entry["path"], entry["reason"])
```

The replay script `drop_block_probe.py`, from the `/claude-api preserved-thinking-migration` workflow, flags any reason outside those three as `WARN`.